**I've heard Anthropic's metrics-review skill says a dashboard has to fit on a single screen. Is that true?**

Yes. The metrics-review skill in Anthropic's product-management plugin treats a dashboard that requires scrolling as having too many metrics, and its instruction is: "If it does not fit on one screen, cut metrics." Two related problems appear in the same list of dashboard anti-patterns. One is "no comparison", where raw numbers are shown without context, such as a current value with no previous period or target beside it. The other is the stale dashboard, whose metrics have not been updated or reviewed in months.